`plugins/example-plugin/commands/example-command.md` is a file in the GitHub repository anthropics/claude-plugins-official. It defines an example slash command for a Claude Code plugin and demonstrates how such a command is structured and which frontmatter options it accepts. Frontmatter is the block of settings between `---` lines at the top of the file. The file follows the legacy `commands/*.md` layout, and its frontmatter reads:

```yaml
---
description: An example slash command that demonstrates command frontmatter options (legacy format)
argument-hint: <required-arg> [optional-arg]
allowed-tools: [Read, Glob, Grep, Bash]
---
```